**Why identical history is reread after changing models in Claude Code**

A conversation can stay word for word the same and still be processed from scratch in Claude Code. This happens because prompt caches are kept per model: what one model cached is of no use to another. When a session moves to a different model, the following request has zero cache hits across the whole history, and you notice a one-time slower, costlier turn. The command that triggers this is `/model`, so choosing a model at the start of a session avoids the cost mid-task.